Public package registries and code hosts can be opened as a group for a Claude Managed Agents (beta) sandbox on `limited` networking, without typing each one into `allowed_hosts`. The membership of the group is maintained by Anthropic and may change, and it adds to the hosts that the developer lists. This access is off by default. The environment setting that enables it is `allow_package_managers`, which goes from `false` to `true`; Java and PHP call it `allowPackageManagers`, while C# and Go use `AllowPackageManagers`.